**Moving a web agent between the Claude API and Google Cloud**

Switching a browsing agent from the Claude API to Claude Models on Google Cloud, whether Anthropic managed or Google managed, doesn't force a model change, and neither does Microsoft Foundry (hosted on Anthropic). Each supports Claude Haiku 5.5; Sonnet 5, 5.5 and 5.6; Opus 4.8, 5, 5.5 and 5.6; Mythos 5, 5.1 and 5.2; and Fable 5, 5.1 and 5.2. Those 14 models accept the browser use tool, `browser_toolset_20260801`, in Messages API requests. Microsoft Foundry (hosted on Azure) has a different list.